**Does the Anthropic Java SDK check a response's shape eagerly or lazily?**

*I'm comparing client libraries and saw `JsonField<T>` in this one. Is that related?*

Validation can be lazy, and `JsonField<T>` is what makes that possible. The SDK represents fields with this type instead of a plain `T`, and lazily validating the Claude API response against the expected shape is one of three things the choice enables.

The second is access to undocumented API functionality. The third is a way to represent two different states: a value that is absent, and a value that is present and explicitly null. Those three capabilities together are the reason the SDK wraps its fields.